**I'm new to pointing a Claude Workspace at our own storage. What storage-related bad-request errors might the update call throw?**

The Claude API's beta Update Workspace endpoint (POST `/v1/organizations/workspaces/{workspace_id}`) has these HTTP 400 codes that name storage, each returned in `error.details.error_code`:

- `external_storage_not_available`
- `human_review_on_with_external_storage`
- `invalid_storage_arn`
- `storage_attach_limit_reached`
- `storage_capacity_reached`
- `storage_not_attachable`
- `storage_profile_mismatch`
- `storage_profile_still_required`
- `storage_verification_failed`
- `transcripts_storage_required`

Storage is set through the `safeguards_storage` and `transcripts_storage` members of `inference_data_privacy`, a field that requires the `efs-2026-10-01` value in the `anthropic-beta` header. Of the codes above, `storage_attach_limit_reached` means that the Workspace has reached its lifetime limit of 100 different External Storage resources, with detached storage counting until it is deleted. One further storage code, `storage_changed_concurrently`, uses HTTP 409 instead.